Priya handles IT for a regional logistics company and keeps an inventory of what each add-on brings into staff software. A dispatcher has asked for the one that moves dashboards from Claude to Perplexity, so Priya needs the exact list of what it exposes.

That add-on is the Perplexity Computer plugin in the Claude marketplace, and it provides four tools:

- `create_asset_download`
- `import-claude-dashboard-from-url`
- `list_thread_assets`
- `read_thread`

One name uses hyphens and the other three use underscores, so Priya copies them exactly. Beside the list she records what the plugin does: it sends a Claude dashboard to Perplexity Computer, which rebuilds it in a new thread. From Claude, the user can then read the thread's status and messages, see the files Perplexity Computer produced, and get download links for those files.